**Q: I've finetuned other models before. What training knobs does the Claude example for Amazon Bedrock set, and do I send them as plain numbers?**

The August 2024 Claude Cookbook tutorial on finetuning Claude 3 Haiku on Amazon Bedrock sets three hyperparameters: `epochCount`, `batchSize` and `learningRateMultiplier`. Its example values are 5, 4 and 1.0, in that order.

They are sent as strings, not numbers. The tutorial defines them as Python numbers and converts each with an f-string when it builds the dictionary:

```python
epoch_count = 5
batch_size = 4
learning_rate_multiplier = 1.0

hyper_parameters = {
    "epochCount": f"{epoch_count}",
    "batchSize": f"{batch_size}",
    "learningRateMultiplier": f"{learning_rate_multiplier}",
}
```

That dictionary is the value of the `hyperParameters` argument of `create_model_customization_job`, the `boto3` `bedrock` client method that launches the finetuning job.